Switching a citation-based RAG (Retrieval-Augmented Generation) app between Claude models is safe for this feature as long as the target is on the supported list. The Mythos options are claude-mythos-preview, claude-mythos-5, claude-mythos-5-1 and claude-mythos-5-2. Fable offers claude-fable-5, claude-fable-5-1 and claude-fable-5-2. Haiku has claude-haiku-4-5-20251001 and claude-haiku-5-5, and Sonnet has claude-sonnet-4-6, claude-sonnet-5, claude-sonnet-5-5 and claude-sonnet-5-6. Opus spans claude-opus-4-5-20251101, claude-opus-4-6, claude-opus-4-7, claude-opus-4-8, claude-opus-5, claude-opus-5-5 and claude-opus-5-6. All of these support search results via `search_result` blocks.